**Questions and answers about Claude Enterprise charges**

**Is Enterprise one flat price?**
No. The bill combines a fixed seat fee for platform access with separate usage charges that depend on what the team consumes. Both prices and plans are subject to change at Anthropic's discretion.

**Our Claude Team plan isn't billed in US dollars. How do we upgrade?**
Contact Anthropic's Sales team. Enterprise plans are billed in USD, and that holds for self-serve and sales-assisted plans equally.

**When are seats charged?**
With the current single Enterprise seat, the organization pays at the start of its annual billing cycle for the number of seats on the plan at that point.

**What happens if we grow partway through the year?**
Seats added during the term are charged immediately, prorated for the remainder of the year. Suppose a plan begins January 1 with 50 seats and 10 more are added on April 1. The charge for those 10 seats covers the remaining months and is made right away.

**Can we reduce our seat count before the term ends?**
Not on a self-serve Enterprise plan, where seats cannot be removed mid-term.

**Our settings list "Chat" and "Chat + Claude Code" seats. What are those?**
They are legacy seat types. They may appear in Organization settings > Organization and access for organizations provisioned before the transition to the single Enterprise seat. The other legacy arrangement is the seat-based plan, which has Standard and Premium seats. Organizations on either legacy type should follow the billing rules for that type.